Nobody at a community theater network has touched the deployment that links Claude to its costume inventory since the day it was installed. Today the volunteer who maintains it finds `is below minimum supported version` in the log.

This line is written by the tunnel client of an MCP tunnel in Claude Enterprise, and the remedy is an upgrade. Which upgrade depends on the tunnel's origin, so she asks an Owner to open its page from **Organization settings > Tunnels** in claude.ai. A **Beta** badge, a **Beta token**, or a missing **Connect tokens** section marks a research preview tunnel.

For a research preview tunnel on a release before 3.0.0, she follows the procedure for upgrading from research preview. In every other case, she upgrades the tunnel stack to the latest release.